A roofing contractor in a small town has a WordPress site that gets steady visits, yet few people ask for an estimate. He wants something to look at the site and tell him how to turn more of those visitors into real prospects.

WordPress Lead Generation & CRO - Automations.app, a plugin listed in the Claude marketplace, is built for that job. CRO stands for conversion rate optimization. According to its listing, the plugin audits a WordPress site URL with the aim of turning more visits into qualified leads, quote requests, demo bookings and subscribers. He adds it with the listing's "Add to Claude" button and supplies his site's URL.

He should read the advice with one disclosure in mind. The listing states that results may recommend a free signup for Poptin's own service or mention Poptin's paid plans.